**Q: Pressing `Ctrl+E` on a shell permission prompt in Claude Code used to explain the command to me. It's gone. Can I switch it back on with `permissionExplainerEnabled`?**

Not in v2.1.257 or later. Claude Code removed the `permissionExplainerEnabled` setting in v2.1.257, and the `Ctrl+E` command explanation on shell permission prompts was removed together with it. The feature itself was taken out, so setting the key can't bring the explanation back.

`permissionExplainerEnabled` was a global config key, one of the short group that Claude Code keeps in `~/.claude.json` instead of in a settings.json file. If you set it in an earlier version, that is the file where it lived.